A product manager at a logistics firm types a single vague line: "We want to do something with Zoom." Lena, the engineer implementing the team's question router, has to decide what happens when a prompt gives almost nothing to go on.

The error handling expectations in the routing reference of `zoom-general`, a skill in the partner-built Zoom plugin (anthropics/knowledge-work-plugins), state that unknown or low-signal prompts route to `zoom-general` with one clarifying question. Signals are keyword matches, such as "webhook" or "video sdk", that point toward a specialized skill. In the reference's example router, `zoom-general` is the final fallback when no specialized skill is picked, and the question is added to the `needsClarification` list:

```ts
if (primarySkill === 'zoom-general') {
  needsClarification.push('Do you need SDK embed behavior, API resource automation, or event ingestion?');
}
```

Lena's router therefore keeps the manager's request with `zoom-general` and asks that one question.